A protocol with every section generated by Anthropic's clinical-trial-protocol skill remains a draft for planning purposes. It still needs a biostatistician's review, a clinical expert's review, Institutional Review Board (IRB) approval and FDA feedback. The same record stores the pathway, Investigational Device Exemption (IDE) or Investigational New Drug (IND), in `regulatory_pathway`, and fills `enrollment_target` with the `adjusted_n_total` value from the sample size calculation. These details appear in the example for `waypoints/02_protocol_metadata.json` in Step 4 of the skill, in the anthropics/healthcare repository.